A clear no on day three versus two weeks of silence: of these two ways to treat a rejected job applicant, the silence is said to cost a small business owner far more goodwill. The practical rule that follows is to get the decline out once the decision is real, without delaying it. That comparison and rule come from Anthropic's Small Business plugin, whose hiring-screener skill states the principle as "Fast beats gentle."